The `zoom-rtms` skill in the partner-built Zoom plugin for Claude is background reference on Zoom Realtime Media Streams (RTMS), and its front matter marks it as not invocable by the user. An excerpt with six of its triggers:

```yaml
name: zoom-rtms
user-invocable: false
triggers:
  - "real-time media"
  - "rtms"
  - "raw audio"
  - "websocket media"
  - "live transcript"
  - "contact center voice media"
```

The skill tells Claude to prefer `build-zoom-bot` first and then to use `zoom-rtms` for stream types, capabilities, and RTMS-specific implementation constraints.